**Does `anthropic-user-profile-id` help on Google Cloud?**

*A colleague on Claude Platform sends `anthropic-user-profile-id` when reading some flagged messages. I'm on Claude Models on Google Cloud (Anthropic managed), so I figured I should copy that. Right?*

No, drop it. On Claude Models on Google Cloud (Anthropic managed) and on Claude Platform on AWS, leave the `anthropic-user-profile-id` header out of every message read in the beta Safety Cases API. A read that carries the header fails. Your colleague's approach applies to Claude Platform, where some Enterprise Admin API keys can read messages sent with a user profile. On your platform those messages can't be read through the API, with or without the header. Use the message's Transcript file in the workspace's Case bucket, if the workspace has one.